**Can CLAUDE.md just be a symlink to AGENTS.md? I have nothing Claude-specific to add.**

Yes, a symlink works in Claude Code when you need no Claude-specific content:

```bash
ln -s AGENTS.md CLAUDE.md
```

Expect silence, because the command prints no output on success. Claude reads `CLAUDE.md` through the link, but writing is different: the Edit and Write tools refuse to write through a symlink. The refusal directs Claude to edit the link's target, `AGENTS.md`, instead. Check one more constraint before committing the link. If you or anyone who clones the repository works on Windows, skip the symlink and use a regular `CLAUDE.md` containing an `@AGENTS.md` import.